**Can I send a letter from the legal-clinic client-letter skill with the template's signature block left as it is?**

Not without checking it first. The templates in the `client-letter` skill, part of the legal-clinic plugin in anthropics/claude-for-legal, use a generic sign-off, and the skill says to conform it to your own rule before sending. The rule in question is your jurisdiction's student practice rule, which can require disclosure language in letters that a law student signs. According to the skill, some jurisdictions demand specific forms. Most require students to identify themselves as a law student or certified legal intern and to identify the supervising attorney. Look up your local rule and adjust the sign-off to match it.